Planning a wedding takes hours, so one developer runs the job as a long Claude Managed Agents session on the Claude API with Claude Opus 5.5. After the venue shortlist is done, the couple announces that every caterer must offer a vegetarian menu. The developer's first idea is to rewrite the agent's standing instructions while the session is still open.

That route is closed, because an agent's own `system` field cannot change during a session. Managed Agents takes a new mid-session instruction as a `system.message` event instead. The developer sends that event with the vegetarian requirement. It applies to that turn and to all later turns, so it doesn't have to be sent again when the agent moves on to tastings and quotes. This is the Managed Agents form of mid-conversation system messages, which are available on select models, Claude Opus 5.5 among them.